Your permission screen appears in every run of connector sign-up with Claude (beta), whether or not the request has `idp_hint=claude`. Anyone can append that parameter to a URL, so it is no evidence about the person or the OAuth client. The screen displays:

* The client's name
* The host of the client's `redirect_uri`
* The email address of the person's account with you

These details let the person see which client wants access, in case it isn't Claude, and notice a wrong account.